A developer whose Model Context Protocol (MCP) server starts as a command on the same machine, over stdio, should reach for the beta MCP helpers in the Anthropic TypeScript SDK, such as `mcpTools()` and `mcpMessages()`. The same advice applies to anyone who wants the server's prompts or resources, or finer control of the connection. A different developer may have a remote server with a URL and care only about its tools. That situation calls for letting Claude connect to the server directly, which the Claude API offers through the `mcp_servers` parameter.